Kept thinking blocks, meaning blocks of Claude's earlier reasoning that remain in the context on the Claude API, make prompt cache hits possible across a conversation. They do not harm model performance. Their cost is space, since they take up more of the context window. Turning thinking off does not necessarily remove them: blocks produced in previous turns can remain in the context and appear on the bill as input.